`ids[]` is an optional query parameter of List Files (`GET /v1/files`) in the Claude API's beta Files API. It takes an array of strings and restricts the result set to files whose `id` appears in that array. The list may hold at most 100 entries, counted after duplicates are removed. `ids[]` is mutually exclusive with both `page` and `limit`. Whenever it is supplied, the response is a single page and `next_page`, the pagination cursor, is null.